After putting the company's own encryption key on a workspace, a developer at an event ticketing service wants to see that the key is being called. He considers writing a logging wrapper around his application's Claude requests.

AWS already provides the record. With customer-managed encryption keys (CMEK) on Claude Platform on AWS, the key is an AWS KMS key in the AWS account that hosts your organization. Once the attached key takes effect, CloudTrail records the calls made to it.

The order is worth knowing. You attach the key on the Claude Console's Data retention page and see **Workspace settings updated.** CloudTrail recording is tied to the key taking effect. Data that already existed in the workspace stays under Anthropic's key, which is why a new workspace is ideal for CMEK.